Dele is a freelance web developer who has his terminal setup arranged the way he likes it. He wants one outside server available both when he codes and when he works in the browser, and he would rather not alter his settings to get it.

The `--web` option in Claude Code, announced on Dec 3, 2026 for paid plans, fits this case. When Dele runs `claude mcp add --web` with a name and the server's https:// address, the remote MCP server is added as a connector. That connector lives on his claude.ai account, which is why his Claude Code configuration stays the same. The connector works in both claude.ai and Claude Code. Dele runs the command, then finishes on claude.ai, which Claude Code usually opens in his browser or offers as a printed link.